**If `thinking` is an empty string, where is the reasoning? Trying to decide whether such blocks are worth saving.**

Save them. On Claude API models with preserved thinking (Claude Fable 5.2, Claude Mythos 5.2, Claude Fable 5.1, Claude Mythos 5.1, Opus 5.5+, Sonnet 5.5+ and Claude Haiku 5.5), the text of a `thinking` block is empty by default, and the block's `signature` is the part that carries the reasoning. A blank block is therefore the normal case rather than a leftover. Any serializer rule along the lines of "skip content whose text is empty" will discard these blocks, and that counts as filtering thinking blocks even if nobody meant to filter anything. Look for such a rule in whatever code writes or reloads your history, and replay the blocks verbatim.